**Q: Coming to Claude Managed Agents with an existing project. Must I write every tool myself, and how do files get in and out?**

You don't have to write everything. Claude Managed Agents offers a built-in toolset, and it also accepts custom tool definitions for the tools that are specific to your project.

File handling has an input side and an output side. For inputs, the relevant concepts are file upload, mount paths and session resources. For results, you can list a session's outputs and download them. The tools page, `https://platform.claude.com/docs/en/managed-agents/tools.md`, also gives the tool result wire format, and files are covered at `https://platform.claude.com/docs/en/managed-agents/files.md`.